A mail summary can account for authentication emails without exposing them by giving only a category and a count:

```
Handled (14) — 6 newsletters, 5 platform notices, 3 sign-in and security codes
```

In this line the codes are marked as handled, and nothing from their subjects, snippets or bodies appears. Their links are neither followed nor reproduced. Naming by category alone, and only when naming is needed at all, is the practice required by the Gmail inbox traps guide in Anthropic's Small Business plugin.